Late in testing, a startup engineer's Zoom note-taking bot sometimes fails as it tries to join a stream, throwing an error that contains the words "Invalid status". He wants to know what it means and how to recover.

The Zoom plugin's RTMS lifecycle document includes an error-handling example, taken from the Arlo sample, for this case. That message indicates the SDK for RTMS, Zoom's media streaming, is in an invalid state. The example wraps the join call in try/catch, waits 2000 ms, and retries through the start handler:

```javascript
try {
  client.join(payload);
} catch (error) {
  if (error.message?.includes('Invalid status')) {
    console.warn('SDK in invalid state, waiting to retry...');
    
    setTimeout(() => {
      handleRTMSStarted(payload);
    }, 2000);
  }
}
```

`handleRTMSStarted` is the function that processes a stream's started event and opens the connection. The retry happens only when the message includes `'Invalid status'`; the example schedules nothing for other errors.